**Pairing a quick check with deeper analysis of Bash commands**

To combine a fast, deterministic check with intelligent analysis of a Bash command in Claude Code, a plugin can list a `command` hook and a `prompt` hook together in the `hooks` array of one `PreToolUse` entry matching `"Bash"`. The two array items look like this:

```json
{"type": "command", "command": "bash ${CLAUDE_PLUGIN_ROOT}/scripts/quick-check.sh", "timeout": 5}
```

```json
{"type": "prompt", "prompt": "Deep analysis of bash command: $TOOL_INPUT", "timeout": 15}
```

The "Advanced Hook Use Cases" reference in the plugin-dev toolkit's hook-development skill calls this layered arrangement multi-stage validation.